Contractors subscribe to a construction-bid service for one-paragraph digests of public tender documents. Every digest is written by `claude-opus-5-6`, and with tenders now arriving by the thousands each day, the developer wants to halve the per-token price without redesigning the pipeline.

`claude-sonnet-5-6` is the Claude API's suggested model for high-volume production work such as summarizing documents. It costs half as much as `claude-opus-5-6` on both sides: $2.00 instead of $4.00 per 1M input tokens, and $10.00 instead of $20.00 per 1M output tokens.

In the Python SDK, the change is the `model` value:

```python
response = client.messages.create(
    model="claude-sonnet-5-6",  # $2.00/$10.00 per 1M tokens
    max_tokens=16000,
    messages=[{"role": "user", "content": f"Summarize this document:\n{tender_text}"}]
)
```

For a day with 30M input tokens and 1M output tokens, the bill is $70 at `claude-sonnet-5-6` prices and $140 at `claude-opus-5-6` prices.